Deciding which trading signals to pursue stays with human researchers when a quant firm runs its research loop with agents. The signals they review have been scored against the firm's criteria by an evaluator agent. Earlier in the loop, hypotheses come from a planner agent, and researcher agents working in isolated copies of the codebase write and test the signal code. Anthropic describes this arrangement in its guide "The AI Investment Firm".